Nothing has to be configured beyond a version and a name when you enable sandboxed Bash and file operations on the Claude API. A Python SDK request shows how small the entry is:

```python
response = client.messages.create(
    model="claude-opus-5-6",
    max_tokens=4096,
    messages=[{"role": "user", "content": "Run code to sum the squares of 1 to 1000"}],
    tools=[{"type": "code_execution_20250825", "name": "code_execution"}],
)
```

The version goes in `type`, and `name` must be `code_execution`. Those two fixed fields form the whole code execution tool definition.